# Measured, curated, calculated: three kinds of data from Claude's ChEMBL connector

The ChEMBL connector links Claude to the most recent version of ChEMBL, the open-access drug discovery database that the European Bioinformatics Institute (EMBL-EBI) maintains. Its contents run to over 2 million bioactive compounds, 15+ million activity measurements, and data from 76,000+ scientific publications. Three of the connector's tools have names beginning with `get_`, and each returns a different kind of information.

**Measured activity: `get_bioactivity`.** This tool answers how strongly a compound interacts with a target. It retrieves quantitative measurements (IC50, EC50, Ki and Kd values) together with assay descriptions, pChEMBL scores, confidence ratings, and references to peer-reviewed journal literature.

**Curated mechanism: `get_mechanism`.** This tool answers how a drug acts on its biological target. Its mechanism of action data is manually curated and covers approved drugs. "Cyclooxygenase inhibitor" is an example of a mechanism description. Entries include an action type (INHIBITOR, AGONIST, ANTAGONIST) and supporting references.

**Calculated properties: `get_admet`.** This tool addresses how drug-like a molecule is. It provides calculated values: ALogP for lipophilicity, polar surface area, hydrogen bond donors and acceptors, Rule of Five violations, and QED drug-likeness scores.

A question about a compound's Ki against a receptor therefore falls to `get_bioactivity`. Asking whether an approved drug is an agonist or an antagonist matches `get_mechanism`, and asking how many Rule of Five violations a molecule has matches `get_admet`.